Each nightly rebuild of a crossword-clue generator installs whichever release of its Claude client library satisfies the requirement. The maintainer has just finished moving the code to 1.x and does not want a rebuild to land on a different major version.

For the `anthropic` Python SDK, the specifier `>=1,<2` keeps the project on the 1.x line:

```text
anthropic>=1,<2
```

The lower bound excludes 0.x releases and the upper bound excludes 2.x. The upper bound has a concrete effect, because 1.x sends API version `2023-06-01` while 2.x sends `2026-10-21`. Before committing any pin, the maintainer confirms with `pip index versions anthropic` that a 1.x release is published and takes the newest one as the target. When that check is impossible, such as with no network, `>=1,<2` is the specifier to write, and it should be reported as unverified.